Daniel maintains a webinar tool and has learned that his Linux bot needs an event loop to stay alive and receive events. He asks what the exact lines are and which thread his handlers will run on.

The Zoom plugin's session-join example for the Zoom Video SDK on Linux uses four GLib calls after joining:

```cpp
g_loop = g_main_loop_new(NULL, FALSE);
g_timeout_add(100, glib_timeout_callback, delegate);
g_main_loop_run(g_loop);
g_main_loop_unref(g_loop);
```

The first line creates the loop. The second registers `glib_timeout_callback`, a function that checks whether the bot should stop, and passes it the delegate that receives SDK callbacks. `g_main_loop_run` then blocks, and SDK events are dispatched on that same thread. The `g_main_loop_unref` line and the cleanup code below it run only once the loop has quit. GLib is needed here because the SDK dispatches its events through Qt/GLib.